**Q: Does Anthropic's Bio-Research plugin have anything that helps me decide which parts of a research idea to lock down and which to leave open?**

Yes. The Bio-Research plugin in Anthropic's knowledge-work-plugins GitHub repository includes a scientific-problem-selection skill. One of that skill's reference files, `references/04-parameter-strategy.md`, is titled "Skill 4: Parameter Fixation Strategy." It helps scientists decide strategically which parameters of a project to fix and which to keep flexible. A parameter here means one of the choices that define a project, such as the system studied, the biological question, the method or the application. The file lays out a phased workflow that begins with an inventory of what is already fixed in the current idea.